Someone who has drawn a schematic or laid out a printed circuit board (PCB) in KiCad may want the design checked before placing an order for the board. The Claude marketplace on claude.com lists a plugin made for that step, covering both boards and schematics. That plugin is called PCB Checker for KiCad.